A PhD student trimming her gene list before training worries that the step might also throw away some of the surface proteins in her antibody panel, and she is unsure how many genes to keep.

In the totalVI workflow for CITE-seq data (RNA plus surface proteins), selection of highly variable genes (HVGs) applies to RNA, and totalVI uses all proteins regardless of HVG. The reference in the scvi-tools skill of Anthropic's Bio-Research plugin picks 4000 genes, noting that more are used for CITE-seq, with the `seurat_v3` flavor on the `counts` layer. It passes `batch` as the batch key only if that column exists, then subsets:

```python
sc.pp.highly_variable_genes(
    adata,
    n_top_genes=4000,  # Use more for CITE-seq
    flavor="seurat_v3",
    batch_key="batch" if "batch" in adata.obs else None,
    layer="counts"
)

adata = adata[:, adata.var["highly_variable"]].copy()
```